**Where to paste Claude's GitLab token**

With a GitLab personal access token in hand, an admin hands it to Claude Tag by pasting it into the field labeled **Claude's personal access token** and clicking **Connect**. The field appears after clicking **Add**, then searching for and selecting **GitLab**. That **Add** button is at https://claude.ai/admin-settings/claude-tag (**Organization settings > Claude Tag**), under **Claude's access**, on the **Claude's connectors** tab. A first token added this way applies to all workspaces and channels immediately.